Writing "500" as a spending cap in Claude Managed Agents (beta) allows $5, not $500, since the figure is a string counted in cents. By the same rule, $25.00 is written "2500". The cap applies to the session and includes the cost of any workflow runs. With the Python SDK, the value goes in `amount` under `max_list_cost`, inside the `budget` argument used at session creation.

```python
session = client.beta.sessions.create(
    agent=agent.id, environment_id=env.id, async_tools={"type": "enabled"},
    budget={"type": "limit", "max_list_cost": {"amount": "500", "currency": "USD"}},  # $5
)
```